**Q: We use Claude Models on Google Cloud (Anthropic managed). The EFS "Connect storage" dialog is asking me to choose a storage provider. Do I just pick Google?**

No. That prompt means you're in the wrong organization. On Claude Models on Google Cloud (Anthropic managed), the **Connect storage** dialog for Enterprise Frontier Safeguards (EFS, in beta) customer-owned storage skips the provider question. It also prefills a project number: the number of the project whose organization will use the bucket.

If you're asked for a provider, or that number isn't the one filled in, open the Claude Console from that project. Then go to the Data retention page, select **Organization**, and click **Connect storage** again. Selecting **Google Cloud Storage** is the step for Claude Platform.